If the Claude Tag API doesn't manage a given Claude Tag setting, an organization owner can keep changing it by hand, and so can other people who are able to save it on a channel. Manual edits to the reply mode (`reply_mode`) go through as well. Both allowances hold while Claude Tag read-only mode is on, even though that mode refuses many other changes in claude.ai and Slack. The API is a beta for Claude Enterprise organizations only.